An organization that needs to know what a broad rollout will cost can measure it on a few people before extending access to everyone. Per-developer costs differ widely by model, codebase size and usage pattern, so a baseline from the team's own work is the recommended starting point. In Claude Code, that means beginning with a small pilot group and collecting numbers through the tracking tools, `/usage` among them.